**Self-test with answers: Inference hooks or the Compliance API?**

Each exercise concerns a Claude Enterprise organization. Inference hooks send governed requests (the inference requests behind a user's conversation or session) to the organization's AI security server, an HTTPS service that answers allow or deny. The Compliance API retrieves records from Anthropic.

**1. A project-scoped restriction must take effect before Claude reads a prompt. Which feature applies?**

Inference hooks. The requirement is to stop a request ahead of the model, and hooks act inline before inference runs. A denied request never reaches the model.

**2. A team wants to review the organization's past chats and projects. Which feature applies?**

The Compliance API. Auditing what occurred afterward is its purpose, so timing settles this case just as it settles the first.

**3. An engineer proposes polling the Compliance API very often in order to block unwanted prompts. Does this work?**

No. Frequent polling still retrieves data after the fact for audit and export. Real-time allow or deny decisions come from Inference hooks.

**4. An Owner has picked which events to check. Is configuration finished?**

Not yet. Choosing what to check is one decision, and choosing how failures are handled is another. Configuration also covers allowing Inference hooks for the organization, setting up and testing the AI security server, and enforcing verdicts. All of it requires `organization:manage`, held only by the Owner and Primary owner roles.

**5. Can the server remove one sentence from a prompt and pass the rest to the model?**

No. Verdicts are limited to allow or deny, and neither rewriting nor redacting is supported.